**Open-ended and limited output**

Open-ended output, in Claude Platform's test for promptable versus non-promptable offerings, means that end customers (your own customers) can get Claude to produce almost anything, such as code, essays, or a video of any scene. Limited output means that they get only what your product allows, such as listings from your catalog or answers about their own bookings. This is the second question of the test, alongside one about instructions.